`agent.created`, `agent.updated`, `agent.archived` and `agent.deleted` follow the lifecycle of the agent resources in a Claude Managed Agents workspace. These beta webhooks should not be confused with the agent events that a session's event stream delivers. `agent.updated` is tied to versioning: it fires when a new version of the agent is published and stays silent for any update that creates no version. `agent.deleted` is final, with no object left to fetch.